Comparing many advisors against one fixed executor is possible with Claude Sonnet 4.6 doing the task, because it accepts 17 guiding models. The candidates run from Haiku 5.5 and Sonnet 4.6 (`claude-sonnet-4-6`), 5, 5.5 and 5.6, through Opus 4.6, 4.7, 4.8, 5, 5.5 and 5.6, to Mythos and Fable 5, 5.1 and 5.2. Each is selected by changing `model` in the definition of the advisor tool, a beta Claude API feature. A model outside the 17, such as Haiku 4.5, triggers `400 invalid_request_error`.